`references/payload-budgeting.md` is the file in the `build-mcp-app` skill (plugin `mcp-server-dev`, repository anthropics/claude-plugins-official) that deals with how much data a tool result can carry. It covers the size caps that hosts place on tool results, the prune-then-truncate approach, and fetching heavy assets via `callServerTool`, through which a widget can call a helper tool on the MCP server.